**Fable 5 vs. Fable 5.2: which specs change, which stay?**

Price and knowledge cutoff change. Claude Fable 5.2 costs $8 per million input tokens and $40 per million output tokens, 20% below Claude Fable 5's $10 and $50. Its reliable knowledge cutoff, the date through which its knowledge is most extensive and reliable, is June 2026, compared with January 2026 for Claude Fable 5.

Four specifications are identical on both models: a 1M-token context window, a 128K-token maximum output on the synchronous Messages API, adaptive thinking that is always on, and a default effort of `high` on the Claude API. Claude Fable 5 is the legacy model and Claude Fable 5.2 is the current one. The migration guide covers what changes when you switch.